**Q: Which file path should I mount so the Anthropic SDK can read the Okta identity token? In Kubernetes it was a projected file.**

A: Okta doesn't put a token file in your runtime. Kubernetes, AWS and Google Cloud are platform-native providers, and they place a token inside the workload's runtime through a projected file or a local metadata endpoint. With Okta, getting the token is your workload's job.

For Workload Identity Federation (WIF), where an external identity token is traded for a short-lived Claude API access token, the Okta flow has two parts in your code. First, call Okta's token endpoint, `/v1/token` under your authorization server's issuer URL, and receive a signed JSON Web Token (JWT). Second, pass that JWT to the Anthropic SDK as the identity token.